`bluesky-account-identity-brief` is a skill in the Bluesky Posts Skills plugin that Automations.app offers in the Claude marketplace. Its job comes before drafting or reporting: it pins down five things about the account in question, namely the correct Bluesky handle, the DID, the account identity, the audience and the brand voice. The skill works as instructions only and does not connect live to Bluesky.